# Before and after: revising a Claude prompt for a grant report

A community garden uses the Claude API to turn volunteer notes into an annual report for its funder.

**Before**

```text
Write our annual report from these notes.
{{NOTES}}
```

Nothing here limits what Claude draws on, and a reader has no way to tell a supported sentence from a hallucination, meaning text that is incorrect or inconsistent with the notes.

**After**

```text
Write our annual report using only information from these notes.
<notes>
{{NOTES}}
</notes>

Once the draft is done, go through each claim and find a direct
quote from the notes that supports it. List the quote and the note
it came from. Delete any claim that has no supporting quote, and
put empty [] brackets where it stood.
```

**Change 1: citations.** Asking for quotes and sources behind each claim makes the report auditable. Verifying with citations counts among the basic strategies against hallucination.

**Change 2: a check after writing.** Claude searches for support once the response exists. The rule is strict: when no quote turns up, Claude must retract the claim.

**Change 3: a limit on inputs and a marker for cuts.** The revision follows Anthropic's press-release example, which pairs two safeguards. Claude drafts "using only information from these product briefs and market reports", then reviews every claim for a direct quote from the documents, removes those without one, and leaves empty [] brackets at each removal. In the garden's report, the brackets show the editor where something was cut.

The revised prompt lowers the risk without ending it, so the coordinator still validates the critical figures.